**Worked example: drafting a protocol title page**

Step 2 of the clinical-trial-protocol skill in Anthropic's anthropics/healthcare repository, the "Clinical Protocol Foundation" subskill, tells Claude to place a formal title page before Section 1 of the protocol. The page is modeled on industry-standard protocols, such as those of pharmaceutical companies, and has seven parts: a metadata table, the protocol identifier, a confidentiality statement, sponsor information, the full title, regulatory identifiers and a footer.

Suppose a hypothetical company sponsors a trial of a drug abbreviated ABC for asthma. The page opens with a markdown metadata table:

```
|Official Protocol Title:|[Full protocol title from synopsis]|
|---|---|
|**NCT Number:**|[TBD - to be assigned upon ClinicalTrials.gov registration]|
|**Document Date:**|[Current date in DD-MMM-YYYY format]|
```

The NCT number stays a placeholder because it is assigned when the trial is registered on ClinicalTrials.gov.

Next comes the identifier. A sponsor's own numbering format is used if there is one. Otherwise the pattern is `PROTO-[InterventionAcronym]-[Indication]-001`, which here gives `PROTO-ABC-Asthma-001`. It is listed with the product name and a protocol/amendment number, for instance "Protocol No.: 001-00" for the initial version.

The confidentiality statement follows. The subskill's example wording is: "THIS PROTOCOL AND ALL OF THE INFORMATION RELATING TO IT ARE CONFIDENTIAL AND PROPRIETARY PROPERTY OF [SPONSOR NAME]." Claude is told to adapt this wording according to whether the trial is academic, NIH or industry-sponsored, and this trial is industry-sponsored.

After the sponsor information, full title and regulatory identifiers, the footer gives the protocol identifier with its version and date, plus a confidentiality marking such as "Confidential".